High on the mountain, a ski resort's grooming-schedule tablet app drops offline often. Its developer has written all the pieces of recovery for the Claude agent session but is unsure which comes first.

Claude Managed Agents (beta) has a set sequence, shown here for the C# SDK:

1. Open a new stream with `client.Beta.Sessions.Events.WithRawResponse.StreamStreaming(session.ID)`. A stream carries only later events.
2. Read the status from `client.Beta.Sessions.Retrieve(session.ID)`, then the history from `client.Beta.Sessions.Events.List(session.ID)`.
3. Stop if the session is `terminated`, or if the newest status event is an idle other than `requires_action` with no `user.message` or `user.define_outcome` after it.
4. Otherwise answer the calls that the whole history shows waiting. Ignore events lacking `ProcessedAt` here, without counting them as handled.
5. Read the new stream, skipping event IDs already handled.

The user message isn't resent at any step, and no tool call may be started twice.